Claude for Financial Services plugins are installed in Claude Cowork from Settings → Plugins → Add plugin. Two methods are offered there. The user can paste the repo URL, `https://github.com/anthropics/financial-services`, and then pick the wanted agents and verticals from the marketplace list. Alternatively, the user can zip any directory under `plugins/`, for example `plugins/agent-plugins/pitch-agent/`, and upload the zip.